**Q: First time creating Jira Cloud tickets through the API. What does the request look like, and can I create a batch in one call?**

Send `POST /rest/api/3/issue` with a `{"fields":{...}}` body. Per the `jira-api` skill's endpoint reference in Anthropic's anthropics/claude-tag-plugins repository, it holds `project.key`, `issuetype` (by name or id), `summary` and `description`, plus fields such as `priority`, `labels`, `assignee.accountId`, `components`, `fixVersions`, `parent.key` and `customfield_NNNNN`. The description is written in Atlassian Document Format (ADF), a JSON tree.

```json
{"fields": {
  "project": {"key": "PROJ"},
  "issuetype": {"name": "..."},
  "summary": "...",
  "description": {"type": "doc", "version": 1, "content": [
    {"type": "paragraph", "content": [{"type": "text", "text": "..."}]}
  ]}
}}
```

The call returns `{key,id,self}`. For a batch, `POST /rest/api/3/issue/bulk` takes `{"issueUpdates":[{"fields":{...}}, ...]}` and creates up to 50 issues.